**Four misconceptions about extra hillclimb results pages**

An extra results page is a static HTML page that goes beyond `report.html` in the Claude API eval workflow. It reports a hillclimb, a series of rounds in which a session proposes a change and the new variant is scored on train cases and held-out test cases.

*"The session can skim some transcripts and write the page by hand."* The session that proposes changes reads no transcripts itself, which is why a script builds the page. Transcript lines may be quoted only where the round's `change.md` has already quoted them.

*"Once a script does the work, held-out data is safe."* A script offers no such shield. The session opens the finished page to check it and at that moment reads whatever the script embedded. Test-split transcripts, artifacts and judge explanations must be left out of the embed and linked as files.

*"A missing cost can default to zero, and a failed attempt can score zero."* Neither substitution is allowed. A cost that could not be computed is written as "not measured", never `$0`. Attempts that errored or were truncated are counted beside the means and do not enter them.

*"A results page is incomplete without a chart."* The chart is optional. A page that includes one plots only what was tried in each round, in the order it was tried, and adds nothing else to the plot.